**"Validator" can mean a document**

The word "validator," as used for Agent Skills on Claude Platform, refers to whatever Claude checks its work against inside a feedback loop (validate, fix errors, repeat). It can be a script, but nothing requires it to be executable. In a Skill that contains no code, a reference document fills the role. A file such as `STYLE_GUIDE.md` sets out the guidelines, and Claude carries out the check itself by reading that file and comparing its draft with what the file says.